# Five mistaken beliefs about Compliance API credentials

Anthropic's Compliance API gives programmatic access to an organization's Claude activity under `/v1/compliance/*`. Which credential works depends on the organization and on the endpoint.

**Belief: every customer starts by creating a key.** Organizations on Claude Platform on AWS and on Claude Models on Google Cloud (Anthropic managed) create neither a Compliance Access Key nor an Admin API key. They read the Activity Feed and call the Safety Cases API with the credentials and base URL of their platform. Google Cloud organizations use that base URL without the workspace.

**Belief: every Claude Console organization belongs to a Claude Enterprise tenant.** A Console organization that has no parent organization is standalone. It is not part of any tenant, and Admin API keys are what it uses.

**Belief: an Admin API key opens the whole API.** Three things have their own access rules: the Activity Feed, the Safety Case endpoints, and reading a flagged message. Everything else needs a Compliance Access Key that carries the relevant scope. The directory endpoints (organizations, users, roles, groups) and the content endpoints (chats, files, projects, project attachments, sessions) are therefore closed to an Admin API key.

**Belief: any Compliance Access Key can call the Safety Case endpoints.** Those endpoints accept some Compliance Access Keys and Console Admin API keys, so holding a key does not by itself establish access.

**Belief: the key that calls the Safety Case endpoints also reads a flagged message.** Reading a flagged message takes an access token instead of a key.